Graduate students in a marine biology lab get a chat helper for their analysis scripts, and every answer should come with Python code from the very first question. Its developer tries placing that rule at the top of the message list.

A standing instruction of this kind is a system prompt, and the Claude API takes it in the top-level `system` parameter, next to `model` and `messages`. The top of the list is the wrong spot: an entry of the form `{"role": "system", ...}` is not allowed as `messages[0]`. In the Anthropic Python SDK the working call is:

```python
import anthropic

client = anthropic.Anthropic()
response = client.messages.create(
    model="claude-opus-5-6",
    max_tokens=16000,
    system="You are a helpful coding assistant. Always provide examples in Python.",
    messages=[{"role": "user", "content": "How do I read a JSON file?"}],
)
```

Here `messages` opens with the student's question, while the rule sits outside the list.